`CreateMemoryStore`, `UpdateMemoryStore`, `ArchiveMemoryStore`, and `DeleteMemoryStore` are the four AWS IAM actions (prefix `aws-external-anthropic`) to deny on Claude Platform on AWS in order to block every write route under `/v1/memory_stores`. That deny does not close one indirect path. A principal holding `CreateSession`, the action for `POST /v1/sessions`, can still attach a store to a session with `read_write` access, which is the default. The agent in that session is then able to write to the store.